Invalid, expired and revoked usually describe keys, but in one Claude Compliance API 401 case they describe a different credential. A client may read a flagged message without sending any Compliance Access Key or Admin API key, and a 401 on such a request points to what it sent instead. That credential is the access token for a flagged message read on the Safety Cases API, and any of those three states causes the error.